How can a developer tell that a Claude API conversation loop is caching properly? The entire earlier prefix should be served from cache, so that count climbs every turn; it appears as `cache_read_input_tokens`. New cache writes should amount to about the last assistant reply and the fresh input, a small share of the conversation, reported as `cache_creation_input_tokens`. Full-price tokens should be limited to whatever follows the final cache breakpoint, which is `input_tokens`. Together these three readings form the healthy-loop signature.